Every night, a bakery chain's deployment job pushes the configuration of its ordering assistant and adds one to a counter in a local file. The developer treats that counter as the assistant's revision number, even on nights when nobody touched the configuration.

Counting calls tracks the wrong thing. In Claude Managed Agents, the agent is the stored object holding model, system prompt and tools, and the condition for a new version is that the update actually changes it. Replacing the system prompt is one such change. The reliable number is the one that the beta agents API returns, shown here with the Java SDK:

```java
var updatedAgent = client.beta().agents().update(agent.id(), AgentUpdateParams.builder()
    .version(agent.version())
    .system("You help shop managers order flour, butter and yeast.")
    .build());
System.out.println("New version: " + updatedAgent.version());
```

The job can record `updatedAgent.version()` and drop its own counter.